The team behind a code-migration service has two jobs in mind: a planner that reasons about architecture, and a worker that reads source files under narrow instructions. They worry that placing both in one session will force them onto the same model and prompt, or mix their conversations.

Claude Managed Agents (beta) keeps them apart. In a multiagent session, where a coordinator agent delegates to other agents, each agent runs in its own thread. A thread is a context-isolated event stream with its own conversation history. The model, system prompt, tools, MCP servers and skills used in a thread come from that agent's own config.

So the team creates the planner and the worker as two agents and gives each the settings that its job needs. The worker could run on a smaller model such as Claude Haiku 5.5 with a narrow `system` prompt. Both agents still share one container and filesystem.